At a craft brewery, the one developer on staff wants Claude to draft tasting notes from her terminal. She has a laptop with a web browser, the command-line tool installed, and no wish to paste a secret value in front of each command the way her older scripts did.

The `ant` CLI, which provides terminal access to the Claude API, has a sign-in command for this case:

```bash
ant auth login
```

It opens a browser-based OAuth flow against the Claude Console, meaning she authorizes the tool through a web page. The resulting credentials are stored locally on her machine, and `ant` then uses them to call the Claude API. A later command such as `ant messages create` relies on those stored credentials. This flow uses a browser; for hosts without one, the CLI supports other ways to sign in and authenticate, including an API key.